Multi-shot summarization, also called few-shot, appends examples of summarized documents to a prompt so that Claude can understand the desired result and produce more structured output. The Claude Cookbook guide "Summarization with Claude" adds 3 examples to its Python prompt for `claude-sonnet-5-5` and leaves the format of the request essentially the same as in its basic, example-free approach. Each example pairs an original document with its summary in XML tags. The first of the three appears in the prompt's f-string like this:

```
<example1>
<original1>
{document1}
</original1>
<summary1>
{sample1}
</summary1>
</example1>
```